# Which route should an agent take to your MCP server?

Two features of Claude Managed Agents (beta) are easy to confuse, because both involve your network. A self-hosted sandbox decides where the agent's code runs: an environment worker, a process on your infrastructure, executes the tool calls. An MCP tunnel decides how Anthropic reaches MCP servers that live in your network. Neither depends on the other, so ask the two questions separately.

**Case 1: the MCP server is private, and execution can stay with Anthropic.** Keep the session in Anthropic's cloud sandboxes and add a tunnel. A typical example is an MCP server in front of a database, or in front of an internal API behind your firewall. Self-hosting isn't required for this.

**Case 2: execution must be on your hosts, and the MCP server is public.** Use a self-hosted environment. A self-hosted session can work with public MCP servers as well as tunneled ones.

**Case 3: you want execution and tool access both inside your boundary.** Combine the features. The worker runs the code on your side, and the tunnel provides the path to the private server.

**Case 4: you already self-host and would rather not set up a tunnel.** Wrap the MCP server as custom tools and have your worker serve them.

| Sandbox | MCP server | Route |
| --- | --- | --- |
| Anthropic cloud | Private | Tunnel |
| Self-hosted | Public | Use it without a tunnel |
| Self-hosted | Private | Tunnel, or custom tools served by your worker |

With a self-hosted sandbox, tool inputs and outputs still flow to Managed Agents on Anthropic's side, so that the model can receive results and pick its next step.